A numbered list of proposed changes, with none of them applied, is what comes out of the read-only review command in the Windsor.ai for Social Ads plugin for Claude. The review takes in every connected ad account. Since the command never applies anything, Windsor.ai's listing says that running it as a scheduled task is safe. The command is:

```
/optimization-review
```